# Nonessential network traffic in Claude Code

Claude Code makes a number of network calls that it classes as nonessential, and one environment variable, `CLAUDE_CODE_DISABLE_NONESSENTIAL_TRAFFIC`, switches them off together. Any non-empty value activates it, with `1` as the usual choice:

```bash
export CLAUDE_CODE_DISABLE_NONESSENTIAL_TRAFFIC=1
claude
```

## What stops

With the variable set, Claude Code disables:

- auto-updates and release notes
- telemetry and error reporting
- the `/feedback` command and Claude-drafted feedback
- checks for the PR and MR status badge
- availability checks, such as the one for fast mode

Feature-flag fetching is disabled too. That has a visible cost: Remote Control becomes unavailable, along with the other features that need feature-flag fetching.

One more effect concerns local work. The background runs of plugin `command` sources are local commands, not network traffic, yet the variable stops them as well because they can trigger dependency installs.

## What continues

Two behaviors fall outside the variable. Auto-install of the official plugin marketplace isn't covered and has a separate switch, `CLAUDE_CODE_DISABLE_OFFICIAL_MARKETPLACE_AUTOINSTALL`. Gateway model discovery is unaffected, since it has an opt-in of its own.

## How to turn it back off

This variable differs from most on/off variables in Claude Code. A value of `0` or `false` is still non-empty, so it still disables the traffic. The way to allow the traffic again is to unset the variable. When it lives under the `env` key of a `settings.json` file, delete the entry and relaunch `claude`, because removing an entry doesn't unset it in a session that is already running.